**I've been testing my skill in the same long chat where I built it. That's fine, right?**

Use a new chat instead, so that Claude has only the skill to go on. Claude Academy's AI Fluency for Scientists (beta) course adds one precaution: if memory is on, turn it off for this chat only, and do so before you send your first message. The Help Center explains how. Then run the skill with this prompt:

```text
Make up a realistic input for my [name of your skill] skill and show it to me. Then use the skill on it.
```

Claude shows you the invented input and applies the skill, which gives you a result to grade.